A doctoral student in history does much of her thinking in conversation with Claude, and she wants her notes, her to-do list and her growing store of findings to end up in one organized place. She looks through the Claude Marketplace plugins pages and finds Craft at claude.com/marketplace/plugins/craft, listed under the tagline "Notes & second brain".

The listing covers her three needs in one sentence: "Create beautifully structured documents, manage tasks, and build a personal knowledge base - all directly from Claude." Her notes can become structured documents, her deadlines can be managed as tasks, and her findings can accumulate in a personal knowledge base. All three jobs are done from Claude itself. The Craft page carries an "Add to Claude" link, which opens in a new tab.